Refusing unlisted hosts without asking the user became possible for sandboxed commands in Claude Code 2.1.219, released July 24, 2026. If a command running in the sandbox tried to reach a host missing from the allowlist, Claude Code could deny the host and skip the prompt. The setting introduced for this behavior was `sandbox.network.strictAllowlist`.